To work out which inbox will receive an answer from Anthropic support, a user only needs to recall which Claude account was signed in when they opened the conversation in the support messenger. That account's email address is the one the support team uses for its replies. The same messages also show up in the messenger, so closing the chat window while waiting does not cause a reply to be missed.